**Am I right that `pia-generation` in Claude for Legal's `privacy-legal` plugin writes the assessment in our own team's format?**

Yes. The `/privacy-legal:pia-generation [feature]` command produces a privacy impact assessment (PIA) in your house format, which comes from the reference PIA supplied during setup. If you didn't provide one, it uses a generic structure, and re-running setup with a reference PIA fixes that.

```
/privacy-legal:pia-generation "Location sharing feature"
```

The command moves through four stages. It asks intake questions, writes the PIA, runs a policy diff (a policy consistency check), and finishes with a conditions list.